Some Claude models require data retention, and a company running its customers' requests on them may still be able to give eligible customers zero data retention. Not every company has this option, and it doesn't extend to every model. Where the product is a promptable offering, accepted terms are not enough by themselves, because eligibility also has to be checked for the customers concerned. Anthropic calls those customers "end customers", and the arrangement is known as offering zero data retention (ZDR) to end customers.